**Q: For live updates in Deal Desk, I figure `sessions.events.stream` is the only call involved and I write all the SSE plumbing myself?**

Neither part holds. Exercise 5 of Anthropic's Deal Desk workshop bridges a Claude Managed Agents session's events to the UI by combining two methods, `sessions.events.list` and `sessions.events.stream`, and emitting SSE (server-sent events) from `app/api/stream/[id]/route.ts`. Much of the plumbing is already written. `lib/sse.ts` contains the SSE encoder, dedup and error bridge, and `lib/chat.ts` is the reducer that turns events into chat messages. Per-thread event streams are done in `app/api/stream/[id]/thread/[threadId]/route.ts`, and `app/api/session/[id]/threads/route.ts` lists the sub-agent threads with `threads.list`.